**Q: I've been on `computer_20251124` for a while. I'm upgrading to Claude Opus 5.6 on Bedrock, and I remember Bedrock keeping the old computer use tool. Can I leave it alone?**

No. Claude Opus 5.6 rejects the earlier computer use tools, on Amazon Bedrock too, and so does Claude Sonnet 5.6. Switch to `computer_toolset_20260801`, which is generally available and needs no beta header. You may be remembering Claude Opus 5.5 and Claude Sonnet 5.5, which still accept `computer_20251124` on Bedrock.

Computer use is offered on all five platforms: the Claude API, Claude Platform on AWS, Amazon Bedrock, Google Cloud Vertex AI and Microsoft Foundry. On each of them, `computer_20251124` and older versions remain beta.